**Study map: the ten web fetch error codes, grouped by subject**

The Claude API's web fetch tool retrieves webpages and PDFs, and it names each failure with an `error_code`. The ten codes are easier to remember when sorted by what they concern. The grouping is a memory aid and says nothing about the order of checks.

| Subject | Codes |
|---|---|
| Form of the URL | `invalid_tool_input`, `url_too_long` |
| Permission to fetch it | `url_not_allowed`, `url_not_in_prior_context` |
| Retrieval | `url_not_accessible`, `unavailable` |
| Volume of calls | `too_many_requests`, `max_uses_exceeded` |
| Content returned | `unsupported_content_type`, `content_too_large` |

**Form.** An address must be well formed and use HTTP or HTTPS; otherwise the result is `invalid_tool_input`. It may run to 250 characters, and anything longer gives `url_too_long`.

**Permission.** `url_not_allowed` gathers several causes under one name. Domain filtering rules can block the address, and those rules include your organization's settings. Anthropic-side restrictions can block it too: private addresses, `robots.txt`, and URLs that appear to contain a credential you did not provide.

**A problem with no code.** None of the ten reports stale content. Web fetch caches results for performance and to avoid redundant requests, so a successful result might not match the latest version at the URL. The cache is managed automatically, and its behavior may change across content types and usage patterns. Setting `"use_cache": false` on the tool definition fetches fresh content and increases latency, which suits explicit requests for fresh data and rapidly changing pages. The setting requires `web_fetch_20260309` or later. Microsoft Foundry deployments hosted on Azure support only `web_fetch_20250910` and therefore have no cache bypass.